An IP paralegal has been asked to start a patent check on a voice feature for a fitness band that will go on sale in the United States first. He has Anthropic's ip-legal plugin from the claude-for-legal repository installed and needs to know what to type.

The command is `/ip-legal:fto-triage`, which runs a freedom-to-operate triage: a structured first look at potentially blocking patents, not a formal opinion. He can follow it with a description of the product, process or feature and the jurisdictions, as in the skill's own example:

```
/ip-legal:fto-triage "an on-device speech recognition model for consumer wearables, US launch first"
```

If he has only the subject, he can give just that, and the skill asks for the rest. It also runs with no argument at all:

```
/ip-legal:fto-triage
```